`StopReason::ToolUse` drives the tool-use loop in the Anthropic Rust SDK (beta). While `reply.stop_reason` equals `Some(StopReason::ToolUse)`, each pass collects the results of all tool calls into a `Vec`, adds the reply and then a user message holding those results to `params`, and calls `create(&params)` again. The loop exits when Claude is done. `GetWeather` below is the tool's input struct.

```rust
while reply.stop_reason == Some(StopReason::ToolUse) {
    let results = reply
        .tool_uses()
        .map(|call| {
            let GetWeather { city } = call.parse_input()?;
            Ok(call.result(format!("It's sunny in {city}")))
        })
        .collect::<anthropic::Result<Vec<_>>>()?;
    params = params
        .add_message(reply)
        .add_message(MessageParam::user(results));
    reply = client.messages().create(&params).await?;
}
```